**Do Claude Code worktree hooks treat exit codes like other hooks?**

*Experienced with `PreToolUse`, new to the worktree events. Is exit 1 harmless there too?*

No, both worktree events have their own rules. For `WorktreeCreate`, every non-zero exit code makes the creation fail, and nothing in the hook's JSON changes that. For `WorktreeRemove`, a non-zero exit code makes the removal fail on one condition: the directory still exists after the hook has run. This differs from an event such as `PreToolUse`, where exit 1 with plain-text or empty stdout is a non-blocking error and the action normally proceeds. A `WorktreeCreate` script therefore has to finish with exit 0 for the worktree to be created.